`claude-for-msft-365-install` is a plugin in Anthropic's GitHub repository anthropics/financial-services. It provides admin tooling for configuring the Claude Office add-in so that the add-in calls an organization's own cloud, such as Vertex AI, Bedrock or an LLM gateway, instead of Anthropic's API. Installation takes two commands: the first adds the repository as a plugin marketplace, and the second installs the plugin from that marketplace.

```bash
claude plugin marketplace add anthropics/financial-services
claude plugin install claude-for-msft-365-install@claude-for-financial-services
```